**With a managed MCP allowlist in Claude Code, what stops a project's `.mcp.json` from adding something else? And does the list shut off Claude in Chrome too?**

Once managed settings contain both `allowedMcpServers` (the approved list) and `allowManagedMcpServersOnly` (which makes it the only allowlist that applies), Claude Code checks added servers against that list. A server in a `.mcp.json` file loads only if it matches, and `claude mcp add` refuses a server that doesn't match.

Claude in Chrome is a different case. Servers built into Claude Code, Claude in Chrome among them, skip the allowlist, so leaving one off `allowedMcpServers` does not block it. To block a built-in server, add an entry for it to `deniedMcpServers`.